**Why a read-and-write-only Postgres role falls short**

Permission to create tables and permission to alter them are both needed when provisioning the database, so a role limited to reading and writing rows doesn't meet the requirement. The reason is that schema migrations are applied by the server itself during boot. The server in question is Claude apps gateway, the self-hosted service between Claude Code clients and a model provider, and this grant is part of its PostgreSQL provisioning step.